**How often a hill-climb checks back in**

Someone who wants to steer every change to their Claude app needs a report and a question after each eval round, which the "one round at a time" option provides. A user comfortable with a fixed batch types a count for "N rounds" and decides afterward whether to go on. Letting the loop work alone until gains flatten is "until plateau", the option `/claude-api hillclimb` recommends. In every case the loop proceeds on its own between check-ins, because a single choice sets both the cadence and the stopping condition.